**Questions and answers on ASM conventions**

These answers come from the ASM schema overview, a reference file in the instrument-data-to-allotrope skill of Anthropic's bio-research plugin. The Allotrope Simple Model (ASM) represents laboratory instrument data as JSON with semantic consistency.

*Where can the official ASM schemas be found?*
The overview points to GitLab. The JSON schemas are in the allotrope-public/asm project, under the `json-schemas/adm` directory: https://gitlab.com/allotrope-public/asm/-/tree/main/json-schemas/adm.

*Why might a unit in ASM output not match what the instrument printed?*
Different instruments may write units in different formats, and the allotropy library normalizes them. The overview gives three mappings, of which only one changes the text:

| Instrument writes | Normalized form |
|---|---|
| "cells/mL" | "(cell/mL)" |
| "%" | "%" |
| "nm" | "nm" |

A cell density therefore gains parentheses and a singular "cell", whereas a percentage and a value in nanometres pass through as they were.

*How does a unit appear in an ASM file?*
A simple measurement is a value datum, an object that pairs a number with its unit, as in `{"value": 95.2, "unit": "%"}` for viability.

*What format do dates and times take?*
The standard is ISO 8601. A measurement taken at 10:30 on 15 January 2024 is written `2024-01-15T10:30:00Z`, which is the overview's own example of an ASM date.